**What the MCP Inspector sends at connect by default**

When nobody has changed a server's protocol era, the MCP Inspector opens the connection with a plain `initialize` request and nothing ahead of it. No probe checks whether the server speaks the 2026-07-28 revision of MCP. Protocol era is the per-server setting that separates pre-revision behavior from behavior as of that revision, and of its three values, the one that produces this probe-free default handshake is `legacy`.